Kofi starts his Claude Code sessions with the `--agent` flag, choosing his `security-reviewer` agent. His tracking script expects that name on every record, yet some records say `"Explore"`. In sessions started without the flag, many records carry no name at all.

The script is a hook, a command that Claude Code runs at lifecycle events and feeds with JSON, and it reads `agent_type`, the agent name. That field is present when the session uses `--agent` or when the hook fires inside a subagent. For subagents, the subagent's type takes precedence over the session's `--agent` value.

This accounts for both symptoms. The `"Explore"` records came from hooks firing inside an Explore subagent, whose type replaced `"security-reviewer"`. The nameless ones came from outside any subagent in sessions without `--agent`. Kofi's script should accept other names and a missing field.